`claude-opus-5`, `claude-opus-5-5`, `claude-sonnet-5-5` and `claude-haiku-5-5` each entered the Anthropic CLI (`ant`) in a different release. Version 1.21.0 (2026-07-24) added `claude-opus-5`, version 1.35.0 (2026-09-22) added `claude-opus-5-5`, version 1.36.0 (2026-09-28) added `claude-sonnet-5-5`, and version 1.39.0 (2026-10-07) added `claude-haiku-5-5`. The last of these releases also gave `/v1/models` lifecycle stage fields and a lifecycle stage filter.